**Q: Role created, group assigned, and my colleague still doesn't see Claude Tag in settings. What did I miss?**

Check their role type. Custom roles, including one that carries the Enterprise plan's **Claude Tag Admin** permission, apply only to members whose role type is **Custom**. Change it on the **Members** page. If your member roles are managed through an identity provider, make the change there instead.

After that, your colleague can open **Claude Tag** under **Products** in **Organization settings**. If it isn't listed yet, have them refresh the page.

Switching to **Custom** takes a member off the built-in Admin role. For a current Admin, the custom role should also set **User Management** to **Can manage** and **Analytics** to **Can view**.